Marisol runs a two-chair hair salon and has tried AI a few times, once for a promo caption and once for a reply to a customer. Each attempt was a one-off, and she wants a routine she can run the same way every week.

The Claude Academy course AI Fluency for Small Businesses covers this in its lesson "Tying it all together." The lesson's 10-minute video applies all four dimensions of the 4D Framework (Delegation, Description, Discernment and Diligence) to build a practical workflow automation for common small business tasks. The goal is a repeatable workflow augmented with AI. Marisol can watch the video, which comes with a summary and a transcript, and then do the lesson's exercise, "Mapping automation opportunities," to pick which salon chore to automate first.